**Q: When I search with the Yelp plugin in Claude, do I just get a list of names, or is there more detail?**

There is more detail than names. The Yelp plugin for Claude lets you search for any local business need, and the results you see are powered by Yelp. According to the plugin's listing in the Claude marketplace, business results feature Yelp photos, ratings, reviews and business information. For service professionals, the results also include response times. The listing closes that list with "and more," so those items are not presented as the complete set of what a result can show.